A developer at a small wealth advisory already has a Python script that gets slide decks out of Claude. The advisers now want spreadsheets as well, and he expects to need a different setup for them.

The change is a single field. In the Claude Cookbook notebook "Claude Skills for financial applications", a skills list tells Claude which of Anthropic's document skills to use. The Excel skill has the `skill_id` `"xlsx"`, while `type` stays `"anthropic"` and `version` stays `"latest"`, exactly as for the PowerPoint skill:

```python
# PowerPoint skill
[{"type": "anthropic", "skill_id": "pptx", "version": "latest"}]
# Excel skill
[{"type": "anthropic", "skill_id": "xlsx", "version": "latest"}]
```

He passes the second list alongside a prompt that describes the workbook's sheets, and the result is an Excel workbook. The notebook requires Anthropic's Python SDK 2.0.0 or later and uses `claude-sonnet-5-5`.